**Knowing what scrutiny AI output needs**

Deciding how to examine an AI response starts with recognizing that the text was generated, one word after another, from patterns of what tends to come next. That awareness tells a reader which sort of scrutiny fits. Claude Academy's AI Capabilities and Limitations course connects this idea to its 4D framework, where the generating mechanism, Next Token Prediction, is described as the basis for Discernment.